A sales director has a customer ready to order and tells the estimator to make the planning price binding, although no drawing has arrived. The quote-build skill in the Claude for Manufacturing plugin does not allow it for a path A line, which is one priced from text specifications with no drawing.

At Gate 4 the estimator may release the line as a budgetary estimate. No release, no override and no yes at Gate 3, where the estimator confirmed the operation list, turns it into a firm quote. Every dimension was read from text, and no tolerance came from a drawing.

If asked to firm it up, the skill tells Claude to say so in one line: a firm quote needs a drawing, and the drawing goes back to `rfq-to-quote` step 7 as path C2. The director's next step is to obtain that drawing.